**Three label reasons that are easy to misread (Inference hooks file frames)**

An AI security server for Inference hooks (Claude Enterprise, with file checks in beta) sees a `reason` when an upload's Microsoft Purview label is `unreadable`. An older binary Office format doesn't settle the outcome by itself: if the label can be read the result is `found`, and only otherwise is it `legacy_binary`. Encryption or rights protection doesn't always show up either, since only some such files report `encrypted`. When label data or its enclosing structure exceeds what the read allows, the reason is `too_large`, which says nothing about the file size limit that the organization uses.

```json
"sensitivity_labels": { "type": "unreadable", "reason": "legacy_binary" }
```